**Two companies, two ways to pay**

Marco runs a twelve-person design agency with no one to maintain servers. His staff want a coding assistant in the terminal and Claude in the browser, and he wants one bill. For him, the API provider for Claude Code (the service it authenticates with and is billed through) should be Claude for Teams / Enterprise. It puts Claude Code and claude.ai under one subscription with no infrastructure to run, and it is the default recommendation for organizations.

His friend Aiko founded a startup that builds everything against APIs and prefers paying for what it uses. Claude Console fits her better: it is the provider to choose when an organization is API-first or wants pay-as-you-go billing. She should check one thing first: features such as cloud sessions and Code Review require a Claude subscription, so her developers may also need Teams or Enterprise seats.